Signing in to the Claude app for iOS or Android to use Claude Code calls for the same claude.ai account that you use for Claude Code. If you belong to an organization, sign in with that same organization too. A claude.ai account is required for both cloud sessions and Remote Control, the feature that drives a local session from the phone. Neither can be reached with an Anthropic Console API key or from a third-party provider such as Amazon Bedrock.